**Routing a conversation to another model partway through**

A router that hands a running conversation to a different Claude model may leave earlier thinking behind. On models with preserved thinking, for example Opus 5.5 or Sonnet 5.5 and later, each block's signature records the model that produced it, and the new model may be unable to read the block. That outcome is normal: nothing is billed for it, the harness is not at fault, and tests to date have shown no 400. It still means lost reasoning, worth reporting beside breaks from edited history. The Claude API response marks each case with a `model_binding_mismatch` entry.